**Moving from Claude Opus 4 to Opus 4.1: was that a big jump, and is there any parameter gotcha?**

Anthropic described Claude Opus 4.1, launched on August 5, 2025, as an incremental update to Claude Opus 4 with enhanced capabilities and performance improvements.

The gotcha is in the sampling parameters. On Claude Opus 4.1 a request could specify `temperature` or `top_p` (nucleus sampling), but not both. Either one alone was allowed. When you point existing Opus 4 code at Claude Opus 4.1, look through your request construction for places that send the two together, decide which parameter you want to control, and remove the other from the request.